# Smoke test: confirm that a first request landed on Claude Platform on AWS

This check follows one inference request from your application into the Claude Console.

1. **Match the header to the endpoint.** An inference or resource request identifies its workspace with a header whose value is `wrkspc_` followed by an alphanumeric identifier:

   ```text
   anthropic-workspace-id: wrkspc_01AbCdEf23GhIj
   ```

   Each workspace is bound to one AWS region. If this one was created in `us-west-2`, only the `us-west-2` endpoint reaches it.

2. **Send the request** and note the time.

3. **Enter the Console from AWS.** Assume an IAM role with `aws-external-anthropic:AssumeConsole` and open the Claude Platform on AWS page in the AWS Console. It offers **Admin** and **Developer**; select Admin for this test, because step 6 needs it. Click **Sign in**. The AWS Console issues a JWT and redirects you to `platform.claude.com`, the standard Claude Console.

4. **Check the organization.** Look for **Account managed by AWS** at the bottom-left of the sidebar. On a first sign-in your Console user is provisioned just-in-time. The **Members** page is not applicable, since AWS IAM manages access.

5. **Find the tokens on Usage.** The page shows token usage by model, workspace, and dimension. Allow a few minutes, since data can lag the request. If the traffic came from Claude Code, it is viewed here too; the **Claude Code** page is unavailable on this platform.

6. **Find the entry on Logs.** Match it by metadata such as time, model, workspace, token counts, and status. You can't match on content, because entries leave out prompts and responses. **Logs** is an Admin page that talks to Anthropic without the AWS gateway, so IAM action checks don't apply.